A solar installer's developer hardcodes the expected set of Slack channels in a test, reasoning that nobody can add one while manual changes are locked. The test fails after a crew lead chats with Claude in a fresh job-site channel.

Claude Tag read-only mode refuses setting a channel up in claude.ai's administrative settings, but three allowed actions can still set one up as a side effect:

* Using Claude in the channel for the first time
* Saving an allowed setting on the channel
* Adding Claude to the channel in Slack, unless Claude is off there

Each can put the channel in the Claude Tag API's list of channels. The crew lead triggered the first. The test should read the current list and accept new entries. The API is in beta and limited to Claude Enterprise organizations.